Film crews planning outdoor shoots use a location-scouting app on Claude Mythos 5.2, and producers want live conditions, not general remarks about the climate. Forcing the lookup isn't possible, since Claude Mythos 5.2 returns a 400 error for the `tool_choice` types `tool` and `any`.

The Claude Messages API alternative is to keep `tool_choice` at `auto` and name the tool in a `user` message. The Python snippet below also checks the outcome:

```python
messages = [{"role": "user", "content": "What's the weather like in London? Use the get_weather tool in your response."}]

def called_tool(content):
    # content: the assistant message's blocks, as JSON objects
    return any(block["type"] == "tool_use" for block in content)
```

The added sentence is a request with no guarantee attached, and Claude might answer without calling `get_weather`. A `tool_use` block, Claude's structured call, is the evidence that the call was made, so the app looks for it before presenting anything as live weather.